A novelist has decided to close her personal Claude account. Her plot timelines and character sheets are artifacts, and she plans to rely on the data file emailed at closing to preserve them.

That plan would lose them. The export that Anthropic emails when a personal Claude account closes doesn't include artifacts. An export requested earlier doesn't solve it either, because a Claude data export lists artifacts as links, and those links can't be opened after the account is deleted or closed. She needs to save every artifact she wants to keep beforehand. While the account is still active, she should open each timeline and character sheet and export or download it, if that option is available, and only then delete or close the account.